Which tab did a browser action run on? For the Claude API's browser use tool (`browser_toolset_20260801`), a two-step rule answers this: take the `tab_id` passed as input to the call if one is present, and otherwise take the active tab. So a call carrying `tab_id` `tab-2` is attributed to `tab-2` even while `tab-1` is active. Claude reads the outcome in the `Tab Context` footer, which the API renders from your `browser_state` tab inventory, on the line beginning `Executed on`.